SDK support for message threads (beta) on the Claude Messages API starts at specific releases. The thread helper, the `thread` request parameter and the tool runner's `thread` option are all present only in these versions or later:

| Language | Minimum release |
| --- | --- |
| Python `anthropic` | 2.2.0 |
| TypeScript `@anthropic-ai/sdk` | 1.2.0 |
| Go `github.com/anthropics/anthropic-sdk-go/v2` | v2.2.0 |
| Java | 3.2.0 |
| C# `Anthropic` | 13.2.0 |
| PHP | 1.2.0 |
| Ruby | 2.2.0 |